**Who actually executes a custom tool, and does my code have to care about its policy?**

Your application executes it, so yes. In Claude Managed Agents (beta), custom tools default to `always_allow`, which passes every call to your application without a check. Change the tool's `permission_policy` to `auto` so the server evaluates each call and allows, denies, or pauses it. Choose `always_ask`, which holds calls for approval, if you cannot undo the tool's effects or if end-user text that you relay should not be enough on its own to trigger it.

Setting the policy is half the job. Since the code that does the work is yours, your application has to run only the calls that are allowed.